Should a link-shortening dashboard search Claude's tool input text for a web address? Its JavaScript developer does exactly that: when Claude calls the app's tool through the Claude API, the code checks whether the serialized input includes `example.com/promo`.

That approach is fragile. Escaping of forward slashes and Unicode characters differs between Claude model versions, so a raw text match on a tool input can fail with newer models. Applications should parse tool inputs with `JSON.parse()` in JavaScript or `json.loads()` in Python, and never do raw string matching on the serialized input.

Here `rawInput` is the serialized input and `url` is a field that the dashboard's own tool defines:

```javascript
const input = JSON.parse(rawInput);
const isPromo = input.url.includes("example.com/promo");
```

The check now runs on the parsed value of `url` instead of on the serialized text.